`jq` extracts fields from the JSON that the Claude API returns to a shell script, and it is the right tool for that job. The line-oriented tools `grep` and `sed` should not be used for it. A JSON string is allowed to contain any character, so a regular expression written for one reply breaks when a later reply includes quotes, escapes or multi-line content. With the body of a Claude Messages API response saved in a variable named `response`, a single field comes out like this:

```bash
echo "$response" | jq -r '.stop_reason'
```